**How many people use ChatAndBuild, and is it mostly in one market?**

Anthropic's case study put ChatAndBuild at 140,000 users spread across 111 countries, so its reach was broad and international at the time the study was written. ChatAndBuild is an AI-powered no-code app development platform built with Claude, and those users create AI applications by describing them in natural language. The 140,000-user and 111-country figures are the ones reported in the case study and describe the platform's size as of that account.